`injection_location` on a Claude Managed Agents (beta) `environment_variable` vault credential is validated in two ways, and both failures return a 400 error. First, at least one of `header` and `body`, the places where the secret can be substituted into an outbound request, has to remain enabled, so a create or update that would disable both is rejected. Second, an explicit `null` is refused, whether given for the object itself or for either field, with the message "omit the field instead".